**Q: A coworker has `/workflow-authoring` in Claude Code and I don't. Aren't the skills that ship with it the same for everybody?**

Mostly, but not entirely. The skills included with Claude Code are called bundled skills, and most of them are available in every session. A few depend on a specific feature, and `/workflow-authoring` is one of those: it is available only when dynamic workflows are enabled.

So check whether dynamic workflows are enabled in your setup. If they aren't, `/workflow-authoring` is unavailable to you even when your other bundled skills work normally. If bundled skills are missing across the board, look at the `disableBundledSkills` setting, which turns them off.